The `sub` claim of a Claude Tag identity token, used in Federated agent access, names one agent in one organization:

```text
wimse://identity.anthropic.com/org/<your organization ID>/agent/<agent ID>
```

Organization IDs start with `org_` and agent IDs with `cagt_`. Both consist only of letters, digits, `_`, and `-`, which means neither can contain `/` or `:`. The `wimse://` form follows the workload identifier specification of the IETF WIMSE working group.